**Q: Our Claude Managed Agents prototype streams session events and waits while a reviewer approves things. I assumed we'd just ship it like that. Any reason not to?**

Yes, two. Streaming is convenient in development because everything happens in one process, but it holds an HTTP connection open for as long as the human is reviewing. That doesn't scale, and it doesn't survive a process restart.

The production pattern for human-in-the-loop work is a webhook, registered in the Console, on `session.status_idled`. When it fires, your server inspects the session's events, puts any pending escalation in front of a reviewer, and posts a `user.custom_tool_result` back whenever the person finishes. The session sits idle until your server responds, with no long-lived connection on your side.